The Novasol plugin's listing in the Claude marketplace names a single tool, `search-properties`. Novasol is a plugin for searching holiday homes across Europe, and `search-properties` is the only entry under the listing's Tools heading. The plugin's stated scope is self-catering holiday rental search.